Finding the areas where a funder should ask for clarification or hold a deeper conversation with a nonprofit, and doing so in a standard way, is the goal that Nick Cain described. Cain, Vice President of Strategy & Innovation at the Patrick J. McGovern Foundation, put it this way: "We're not trying to spit out a single composite score that says yes or no." He was speaking of Grant Guardian, the foundation's tool built on Claude, which it does not expect to be the deciding factor in a grant.